Anthropic's webinar "Claude Code Advanced Patterns," available on demand, covers context strategies meant to keep Claude Code effective in large, messy, real-world codebases. Three strategies for large repositories are named. The first is structuring the CLAUDE.md file for monorepos, the second is managing context windows across hundreds of thousands of lines of code, and the third is keeping Claude focused on the task at hand.